**The `scripts/` folder in a skill**

`scripts/` is an optional folder in a custom skill that holds code Claude runs while following the skill. It suits work that is more reliable as a program than as written instructions. This Python example, `scripts/check_contrast.py`, checks whether a text and background color pair has enough contrast:

```python
import sys

def luminance(hex_color):
    r, g, b = (int(hex_color[i:i+2], 16) / 255 for i in (1, 3, 5))
    f = lambda c: c / 12.92 if c <= 0.03928 else ((c + 0.055) / 1.055) ** 2.4
    return 0.2126 * f(r) + 0.7152 * f(g) + 0.0722 * f(b)

fg, bg = sys.argv[1], sys.argv[2]
l1, l2 = sorted((luminance(fg), luminance(bg)), reverse=True)
ratio = (l1 + 0.05) / (l2 + 0.05)
print(f"{ratio:.2f}", "OK" if ratio >= 4.5 else "LOW")
```